# Design note: how Claude Tag works with GitHub

**Scope.** Claude Tag is Claude in Slack. The routing and repository limits below describe channel sessions in an Anthropic-hosted environment.

**Identity.** In a channel, Claude doesn't borrow the account of whoever tagged it. It holds service credentials of its own: the Claude app in Slack, the Claude GitHub App for code work, and, for any other connected tool, a service account whose credential a connector holds. One-to-one DMs with `@Claude` differ for members who have connected a Claude account. Those run on the member's own claude.ai account with the member's personal connectors, and the work is attributed to the member. Pull requests are the exception: the Claude GitHub App authors them from DMs too.

**Route.** GitHub API requests and git operations pass through a dedicated GitHub proxy. It keeps the GitHub credential outside the session's sandbox and applies restrictions on pushes and GraphQL. The three allow layers that govern other outbound traffic (a credential's allowed websites, an allowed domain, and the environment's network access setting) don't govern this route.

**Boundary.** Repository grants take their place. API requests, source archive downloads, and anything in a private repository are confined to repositories an admin granted to the channel, and the proxy refuses them when the session doesn't have the repository. One exception remains: git may still be able to clone ungranted public repositories, with no credential.

**Consequence for data flow.** An Anthropic-hosted sandbox has two exits. One leads to GitHub through the GitHub proxy. The other leads to hosts that an allow layer covers, and admins set each of those layers. Requests to any other host are blocked, so a review of where data can travel looks at both the allow layers and the repository grants.